Months ago, a contract-drafting product paired a cheaper Claude model with a stronger one that it could ask for help. New model versions have shipped since, and the team has never revisited the arrangement.

In Claude Platform's advisor strategy (the advisor tool is in beta), the executor runs the loop and the advisor supplies plans and corrections. The advisor can only hand over capability that the executor lacks, so the size of the gap between them limits the benefit. On GPQA Diamond, for instance, Claude Sonnet 5.5 alone tied Claude Opus 5.5 alone at 91% with refusals counted as wrong, and Opus 5.5 led by about 2 points on the questions each answered.

Releases move both the capability gap and the price ratio between models. The team should rerun its drafting tests at every model release, comparing the pairing's score and cost with the executor alone.